Whether a quarter counts as good or bad depends on more than the EPS number, so the earnings preview devotes three to five bullets on its second page to the other metrics that will decide it. For each one the reader gets the metric itself, the expectation held by consensus or management, and the reason it is important. The S&P Global plugin's earnings-preview-single skill titles this list "Key Metrics Beyond Headline EPS".